A staff engineer notices that her team finds bugs quickly but fixes them slowly, because someone still has to write the change and put it up for review. She asks whether any vendor has joined those steps together.

Sentry did, by Anthropic's account. It paired Seer, its debugging agent, with a Claude-powered agent that writes the patch and opens the PR, the pull request that developers review. The result, according to Anthropic, is that developers go from a flagged bug to a reviewable fix in one flow. Anthropic also reports that the integration shipped in weeks instead of months on Claude Managed Agents, its suite of APIs for building and deploying cloud-hosted agents.